Every week, Omar has to tell the owner of a regional bike shop chain why website results moved, and a bare "traffic was up" never satisfies her. He wants a comparison against an equivalent period and an explanation of what drove the change.

In the HireOtto Marketing Skills plugin, the `ga4-performance-review` skill handles this. It reviews website and marketing performance in GA4 across comparable periods and identifies changes in acquisition and in conversions. It then investigates the meaningful drivers behind those changes, using native batch reporting.

The plugin reaches GA4 through the Hireotto Ga4 connector at ga4.hireotto.com. With it, Omar's report can cover three layers: how the periods compare, which acquisition and conversion figures shifted, and what caused the shifts that matter.